What should she even ask for? Priya, a freelance translator, is sitting in front of the AI tool she has used for months, trying to get out everything it has learned about her so she can bring it to Claude. She imagines asking a long series of questions across many chats and stitching the answers together.

She doesn't have to compose the request herself. For importing memory into Claude, Anthropic provides a ready-made prompt, and it is written specifically to help a user get all of their context in one chat. Priya copies that prompt and pastes it into a chat with her current provider; Anthropic says it can be used with any AI provider. That is the first step of the import. In the second, she pastes the results into Claude's memory settings, and Claude updates its memory.